**Quality register record versus the NCR contract**

The quality register record is kept as its own contract in Anthropic's claude-for-manufacturing plugin, apart from the NCR contract in `ncr.md`. The reason is stability. The NCR (nonconformance report) is the handoff between two skills, emitted by `ncr-writeup` and consumed by `root-cause-capa`, and it is meant to stay stable. The register record is a different thing: the register's row. It copies the few NCR fields that the register shows and adds the fields that only a register needs.